**Fixing an error or following one item in the weekly digest**

Suppose a teammate spots a mistake in this week's status digest, or wants one particular item followed into next week. Writing in the thread beneath the post is enough, and the following digest will include it. The option is open to every person in the channel, whether or not they set up the weekly post. Claude Tag, which brings Claude into the channel as @Claude, treats these thread replies as steering for its digest routine.